The `clearance` skill in the ip-legal plugin of Anthropic's claude-for-legal repository runs a first-pass trademark triage, and it never concludes that a mark is clear. This limit comes first in its list of things it does not do: "**Conclude a mark is clear.** Ever. The loudest guardrail in the plugin." A "no obvious conflicts" result means only that the triage did not find anything. When Claude is uncertain, the skill tells it to flag the issue so that the attorney decides.